**Q: What does Claude for Manufacturing ask about during setup, and in what sequence?**

The plugin's `onboarding` interview runs ten groups in a fixed order:

1. Systems
2. Documents
3. Export folder and dropped files
4. Time configuration
5. Vocabulary and report depth
6. Sites
7. Capability profile and machining data
8. Standards, clauses and approved suppliers
9. Templates
10. Commercial rates

The sequence is deliberate. It front-loads whatever can be read rather than asked, so the user ends up answering fewer questions. Documents, for example, are collected in bulk, classified and mined in group 2, which lets later groups such as vocabulary or the capability profile become confirmations where a document already held the answer.